**Checking whether a Zoom Video SDK participant is muted**

Whether a user is muted takes two calls in the Zoom plugin's Linux session-join example. The first, `getAudioStatus()` on an `IZoomVideoSDKUser*`, yields an `IZoomVideoSDKAudioStatus*` that the code null-checks. The second, `isMuted()` on that status object, gives the answer. The example runs this check for each listed user when the SDK invokes `BotDelegate::onUserAudioStatusChanged`.

```cpp
IZoomVideoSDKAudioStatus* audioStatus = user->getAudioStatus();
if (audioStatus) {
    printf("[EVENT] Audio status for %s: Muted=%s\n",
          user->getUserName(),
          audioStatus->isMuted() ? "Yes" : "No");
}
```